An IT administrator at a logistics firm doesn't want Claude scheduling repeat work on shared servers while nobody is watching. She switched scheduling off in the morning, yet an engineer reports that a recurring check still fired at lunch.

The key involved is `scheduledTasksEnabled`, and its timing explains the report. In a Claude Desktop SSH remote session, a Claude Code engine on the host that starts while `scheduledTasksEnabled` is `false` has none of Claude Code's scheduling tools, so `/loop` can't schedule work. An engine that is already running keeps those tools until Claude Desktop replaces it. The engineer's session began before the change, so it could still schedule.

The setting also doesn't block every unattended turn (a stretch of Claude's work until it finishes responding). Other events, such as the end of a background command, can still start one.